**Comparison: Claude in Claude Enterprise and Claude Tag in Slack**

Anthropic's guide "The AI investment firm" describes two places where staff put questions and longer tasks to Claude. One is Claude Enterprise. The other is Claude Tag, also written as @Claude in Slack, which brings Claude into Slack threads.

| | Claude and Claude Enterprise | Claude Tag |
|---|---|---|
| Who uses it | Teams ask questions, and analysts request help on a name. | Several people can work with Claude at once in one thread. |
| What it draws on | It answers across the firm's research, data, and documents. | It reads the thread and answers with the firm's data. |
| Longer work | Claude acts as an agent when given a goal and can run tasks on a schedule. | Claude takes on longer tasks. |
| What people see | Answers carry citations, and each step is shown as Claude works across files and the browser. | Updates are posted in the thread. |

The guide's examples differ as well. In Claude Enterprise, analysts ask Claude to bring them up to speed on a name or to draft a first take, and agent goals include the overnight earnings run and a due-diligence questionnaire. With Claude Tag, engineers can tag in Claude and the principal engineers involved to triage a break, and an investment team can work through an idea together.

In its account of Claude Enterprise, the guide also covers access to data. Besides the connectors for financial data providers, other connectors use the Model Context Protocol (MCP) to link Claude to Snowflake, Databricks, and the firm's own systems.